**Beginner here. A script wants a value starting with `wrkspc_`, and all I know is that we use the default workspace. How do I get it?**

That value is the workspace ID, and the default workspace has one like any other. The quickest route is the Workspaces page in the Claude Console at `platform.claude.com/settings/workspaces`. Its **ID** column shows each workspace's ID, and the default workspace is listed there too. An ID looks like `wrkspc_01JwQvzr7rXLA5AGx3HKfFUJ`.

From code, use List Workspaces in the Admin API, which requires Admin API credentials. That endpoint omits the default workspace unless you pass `include_default=true`, so include the parameter in your case.